A cache probe script belongs in the same delivery as a prompt-caching code change for the Claude API. The probe sends one representative request twice, byte-identical, and prints the usage meters for both calls. Shipped alongside the caching diff, it lets the developer who receives the change run the before/after comparison personally and see how cache usage differs once the change is applied.